**Explicit IDs versus sessions: expressiveness in SEP-2567**

Explicit IDs, the server-minted state handles that SEP-2567 (created 2026-03-11) puts in place of Model Context Protocol (MCP) sessions, provide as many scopes as the model creates. Each one can be shared or isolated independently of the others. A session, by comparison, gives exactly one scope per connection. The proposal concludes that anything a session can express can be expressed with a single ID the model creates when the conversation starts, while the converse does not hold.